# Worked example: totaling tokens for a workflow run from Claude Code spans

A team uses Claude Code's beta OpenTelemetry tracing and wants the token total for one run of the Workflow tool. Token counts live on `claude_code.llm_request` spans, which record model requests.

**Step 1: select the run.** Spans from an agent that a workflow spawned have `workflow.run_id`, whose value starts with `wf_`. Agents started any other way lack it. The team filters on that ID because `workflow.name` shows `custom` in place of a user-authored name unless `OTEL_LOG_TOOL_DETAILS` is set.

**Step 2: read one span.** The counts here are illustrative.

```text
input_tokens            1200
cache_read_tokens       8000
cache_creation_tokens    800
output_tokens            500
```

`input_tokens` leaves out anything read from or written to the prompt cache, so the full input is 1200 + 8000 + 800 = 10000. On Claude Code v2.1.331 or later, `gen_ai.usage.input_tokens` already includes cache reads and writes. That version requirement also covers `gen_ai.usage.output_tokens`, `gen_ai.usage.cache_read.input_tokens`, and `gen_ai.usage.cache_write.input_tokens`.

**Step 3: account for multiple attempts.** From v2.1.349, if Claude Code logs several `api_request` events for one request's attempts, each token count on the span is already their sum. Adding the events on top of the span would count those tokens twice.

**Step 4: break the total down.** Group by `model` (duplicated as `gen_ai.request.model`), by `speed` (`fast` or `normal`), or by `llm_request.context`, which is `interaction`, `tool`, or `standalone` according to the parent span. On v2.1.274 or later, `effort` is `low`, `medium`, `high`, `xhigh`, or `max`. Keep a bucket for missing values, because `effort` is absent when Claude Code sends no effort level, as with a model that doesn't support effort.